**One-key toolset entry in a code review**

*Reviewing a pull request for a Claude Managed Agents agent. The tools list has only a `type` for the toolset. Bug, or fine?*

```python
tools=[{"type": "agent_toolset_20260401"}]
```

This Python is valid, since `default_config` is optional in Claude Managed Agents (beta). What deserves a review comment is the effect: in the API, that entry enables the agent toolset under its default permission policy, `always_allow`, so its calls run unchecked.

On Amazon Bedrock the same entry behaves differently. It gets `auto`, where the server allows, denies, or asks you, or `always_ask` where `auto` isn't available. If the author wants a particular behavior, ask them to state it in `default_config.permission_policy` on the entry, for example `{"type": "always_ask"}` to hold every call for approval.